The `low`-then-`high` policy for Claude Opus 5.5 runs every task at `low` effort and repeats only the failed ones at `high`. Computed task by task from Anthropic's September 19 to 20, 2026, runs on its SWE-bench Pro subset, the policy solved 96.4% to 97.5% of tasks across run pairings for about $0.17 USD. Running everything at `high` did worse on both counts, solving 94.8% to 95.8% for $0.29 USD.